An admin who wants Claude API spans delivered to an observability platform can set this up in the Claude Console in three moves: click **Add destination**, configure the fields, and click **Add destination** again to save. Giving the destination a **Name** is optional. All of this starts on the organization's OpenTelemetry settings page, https://platform.claude.com/settings/opentelemetry.